**Is there a way to try Claude Code's spell checking once, without touching my permanent config?**

Use the `--settings` command-line flag, which applies to that session only. First save the setting in a JSON file, such as `spellcheck.json`:

```json
{
  "spellcheck": { "enabled": true }
}
```

Then start Claude Code with that file:

```bash
claude --settings spellcheck.json
```

Misspelled words in the prompt input are underlined for that session, provided aspell, hunspell, or ispell is installed and on your `PATH`. To confirm that it's working, type a misspelled word and a space. A `spellcheck` value in your organization's managed settings takes priority over the `--settings` file.